A managing partner at a small estate-planning firm is refreshing the letter that new clients sign. The template was written before the firm began using Claude for drafting, and it says nothing about AI tools. She has already sorted out the firm's plan and retention settings and assumes the job is done.

Anthropic suggests one more item for lawyers using Claude: reviewing their own client-consent and engagement-letter practices. Several bar opinions address these practices, including ABA Formal Op. 512 (2024), which applies existing duties to generative AI rather than prohibiting its use.

The partner's next step is to read ABA 512 and any opinion from her state or local bar, then compare them with the firm's letter and consent process. Anthropic's suggestion reflects its perspective as of June 2026 and is not legal advice. What fits depends on her jurisdiction, clients and matters.